A self-hosted Claude Managed Agents server reaches no MCP server until you allow hosts by exact name. To permit all ports on a host, write just the hostname; to permit particular ports, write one `host:port` line per port. Choose a single style for each host, because startup fails when a host shows up both bare and with a port. These entries go in `mcp.allowed_hostnames`, also settable as `CMA_MCP__ALLOWED_HOSTNAMES`.